**Tracking mouse movement and elapsed seconds in a backdrop**

Hover tracking can't be built in a Claude Code mod's JavaScript hooks: `ui.pointer` responds to clicks on the backdrop and stays silent while the pointer merely moves. Follow the cursor on the GPU side instead, by looping over `pointers` in the shader file. When an effect should change as seconds pass, use the count of seconds since the shader started, exported by `claude-code/shader` as `time`. Both apply to `Shader` backdrops in the Desktop app's Code tab (v2.1.326 or later).

```typescript
import { pointers, time } from 'claude-code/shader'
```